Copying Anthropic's sample browser agent for the beta SDK browser toolset leaves two edits to make: the import must name a real provider's package, and the constructor must be that provider's driver class, configured by following the provider's own docs. The driver is what operates the browser for Claude. The names to replace are invented ones:

```python
from example_browser_provider import ExampleBrowser  # made-up provider

with ExampleBrowser() as browser:
    ...
```

In TypeScript, the invented package is `example-browser-provider`, with the same `ExampleBrowser` class.